Dragging the whole old folder on top of the new one looks like the quickest way for a solar-installation firm to preserve its tweaks to the site-survey agent's server. Some of those tweaks are new files; others are edits to files that came in the package.

A Docker Compose upgrade of self-hosted Claude Managed Agents treats the two kinds differently. Files the firm added to the old Compose directory are copied to the new one. In its own Compose files, it checks that relative paths still work from the new location.

Files that came from the old archive and were edited afterward are not copied, because the old versions would discard the new release's changes. Each edit is repeated by hand in the corresponding new file. The settings files `.env` and `compose.config.yaml` are handled separately, by the copy command run at extraction.